An IT team keeps an activity log of the stored logins its agents use. One afternoon an admin retires a single group of logins, and the log receives a burst of notifications that looks like a bug.

The burst is expected. Claude Managed Agents (beta) emits webhooks for vaults and their underlying credentials: `vault.created`, `vault.archived`, `vault.deleted`, `vault_credential.created`, `vault_credential.archived`, `vault_credential.deleted` and `vault_credential.refresh_failed`.

Vault-level actions cascade. Archiving a vault emits `vault.archived` plus a `vault_credential.archived` event for each underlying credential. Deleting a vault emits `vault.deleted` plus a `vault_credential.deleted` event for each credential. Archiving a vault with four credentials thus produces one vault event and four credential events for an endpoint subscribed to both types. The log should allow for credential events arising either from a direct action or from a vault action.